The `toolset_name` field marks which Claude API `tool_use` blocks come from the `computer_toolset_20260801` toolset, the computer use tool for desktop control. Such blocks carry `"toolset_name": "computer"`, while `name` holds the member tool being called. Several of them often appear in one turn, which is known as a batch action. A single block from a `claude-opus-5-6` response looks like this:

```json
{
  "type": "tool_use",
  "id": "toolu_01WkoTUvSHDzTBu2xnGk8Ep8",
  "name": "left_click",
  "toolset_name": "computer",
  "input": { "coordinate": [512, 742] }
}
```